Morning Consult is listed in the Claude Marketplace as a plugin, and its page carries an "Add to Claude" button for adding it to Claude. The tagline under the plugin's name reads "Global market intelligence: brands, economy & politics." The listing presents the plugin as a way to put Morning Consult intelligence to work inside the AI tools that a team already uses.